`not_checked` is the `type` that `purview_sensitivity_labels` carries when Anthropic didn't read a file's Microsoft Purview sensitivity labels, or when the read didn't finish. Files over 30 MiB are one case in which the labels aren't read. The value also serves as the fallback for clients of Anthropic's Compliance API: treat any `type` other than `found`, `unreadable`, `not_applicable`, or `not_checked` as `not_checked`. These labels are in beta for Claude Enterprise organizations.